Patent workflows can be run directly in Claude through a plugin that links Claude to Solve Intelligence. The plugin carries the same name, Solve Intelligence, and appears in the Claude marketplace. Three activities make up its tagline, which reads "Search, draft, and chart patents". According to the listing, the purpose of connecting is to have that patent work happen inside Claude itself.